An agent in Claude's Managed Agents comes without a `thinking` field, so a developer looking for a place to set `display` won't find one. Session events are the way to follow that agent's progress. The missing field is also why one Messages API beta has no counterpart there: thinking titles, the short status lines streamed while Claude thinks. They depend on a streamed Messages API request with `thinking.display` set to `"titles"` and the `thinking-display-titles-2026-12-01` beta.